**Issuer URL** is an optional field in the **Connect an authorization server** dialog of Claude Tag's **Federated agent access** page, and it decides the audience of the token presented to the server. Left empty, it makes the token endpoint itself the audience. When it's filled in, it should hold the issuer identifier that the authorization server uses, written as an HTTPS URL on the same host as the token endpoint.